**`kubectl` finds no pod for a sandbox in my self-hosted Claude Managed Agents cluster. Is its `/workspace` out of reach?**

A temporary pod can copy it. Install `jq` and set `$SANDBOX` to the sandbox name. This builds `copy-workspace-$SANDBOX` from the sandbox's pod template, mounts the persistent volume claim `workspace-$SANDBOX` read-only, waits for Ready, archives the files, and deletes the pod. Here `cma` is the environment's namespace.

```bash
kubectl -n cma get sandbox "$SANDBOX" -o json | jq --arg volume "workspace-$SANDBOX" '{
  apiVersion: "v1", kind: "Pod", metadata: {name: ("copy-" + $volume)},
  spec: (.spec.podTemplate.spec | {
    runtimeClassName, nodeSelector, tolerations, imagePullSecrets, securityContext,
    automountServiceAccountToken: false, restartPolicy: "Never", terminationGracePeriodSeconds: 1,
    containers: [.containers[] | select(.name == "worker") | {
      name: "copy", image, resources, securityContext, command: ["sleep", "3600"],
      volumeMounts: [.volumeMounts[] | select(.mountPath == "/workspace") | .readOnly = true]}],
    volumes: [{name: "workspace", persistentVolumeClaim: {claimName: $volume, readOnly: true}}]})}' \
  | kubectl -n cma create -f - &&
  kubectl -n cma wait "pod/copy-workspace-$SANDBOX" --for=condition=Ready --timeout=5m &&
  kubectl -n cma exec "copy-workspace-$SANDBOX" -- tar -C /workspace -cf - . > "$SANDBOX.tar"
kubectl -n cma delete pod "copy-workspace-$SANDBOX"
```